**A 400 from the Claude API's file metadata call always means I typed the request wrong, right?**

Don't assume that before reading the error code. The Claude API's Get File Metadata endpoint (`GET /v1/files/{file_id}`) has four specific error codes, and every one of them arrives with HTTP status 400:

- `claude_code_key_creator_not_member`
- `cmek_key_disabled`
- `cmek_key_network_blocked`
- `organization_on_hold`

Because all four share the same status, the number 400 alone won't tell you which case you hit. The code is found in the response body at `error.details.error_code`. These four are not the whole set of possible failures either: this endpoint, like any Claude API method, can also return the general HTTP errors, so your error handling should cover those too.